Victor's company routes model traffic through its own LLM gateway, which developers select with `ANTHROPIC_BASE_URL`. He wants Claude Code to accept that host and no other address a developer might type in.

In the managed setting `allowedProviders` (Claude Code v2.1.285 or later), the entry `"customEndpoint"` covers the Anthropic API or a cloud provider's API sent to another host. Examples are a gateway named by `ANTHROPIC_BASE_URL` or by a provider's endpoint variable such as `ANTHROPIC_BEDROCK_BASE_URL`.

```json
{
  "allowedProviders": ["customEndpoint"]
}
```

Listing it isn't enough. Claude Code admits a custom endpoint only for the exact value pinned in a managed `env` block, so Victor also sets `ANTHROPIC_BASE_URL` to the gateway's address there. When an administrator source on the machine sets the list, only the `env` blocks of the machine's own administrator sources count as pins. When only server-managed settings set it, their `env` value counts too.